An integration engineer is filling in a configuration file for a new HTTP client and needs two addresses: where requests about Zoom video channels should go, and where the machine-readable description of those requests lives.

Both appear in the Video Management reference of the Zoom plugin, a partner-built Claude plugin in Anthropic's knowledge-work-plugins repository. According to that file, the Zoom Video Management API has the base URL `https://api.zoom.us/v2`, and its canonical OpenAPI JSON is published at https://developers.zoom.us/api-hub/video-management/methods/endpoints.json. Paths in the inventory are appended to the base URL, so listing channels looks like this:

```
GET https://api.zoom.us/v2/video_management/channels
```

The OpenAPI JSON is the document that the plugin's inventory mirrors. For authentication details, the reference points to a separate file, `authentication.md`.